Halfway through writing yet another helper module for an insurance-quote comparison site, Mateus wonders how much of his home-made plumbing around the Claude API duplicates something that already exists. He does not know the feature names, so keyword searches have not helped much.

The Claude Platform Features Overview page suits a developer who knows the need but not the name. It lists the platform's features, and for each one it says what the feature is for and where it is available. Mateus can read down the purposes, match them against his helper modules, and check availability before he deletes any code. The page is served as Markdown because its URL ends in `.md`:

```bash
curl https://platform.claude.com/docs/en/build-with-claude/overview.md
```

In an agent session that has the Claude Platform docs MCP server's `search_docs` and `get_doc` tools, those tools are the recommended way to read it.